# Checking and handing over an entry in the journal-entry skill

A drafted entry is not treated as final in the journal-entry skill of Anthropic's finance plugin, found in the GitHub repository anthropics/knowledge-work-plugins. The skill places an eleven-item review checklist before finalization and then specifies what Claude is to deliver.

Six of the items concern the entry's own contents. Debits must equal credits, and the accounting period must be the correct one. Account codes must be valid and must map to the right general ledger (GL) accounts, while department or cost center coding must also be correct. Amounts must be calculated correctly and come with supporting detail. The memo or description must be "clear and specific enough for audit."

The other five look at the entry's context. It should be consistent with prior period treatment. Its reversal flag should be set appropriately, and the checklist notes that accruals should auto-reverse. Supporting documentation should be referenced or attached, the entry should fall within the user's approval authority, and it should contain no unusual or out-of-pattern amounts that need investigation.

After the checklist comes the output step, which names five deliverables. The first two are the formatted journal entry and the calculations that support it. The third, a comparison to the prior period entry of the same type, is provided if such an entry is available. The fourth is a list of any items flagged for review or follow-up. The last is a set of posting instructions, covering manual entry or an upload format for the user's enterprise resource planning (ERP) system. The skill says that qualified financial professionals should review all entries before posting.